The codes `scan_pending` and `scan_failed` both concern a plugin version's content scan in the Claude Enterprise Plugins API, but they call for different handling. `scan_pending` comes with status `409` and means that the version's `content_scan` field reads `processing`; retry once the scan finishes. `scan_failed` comes with status `400` and means that the scan blocks the version, so it cannot be served. One remedy for `scan_failed` is to choose another version.